A marina's morning bulletin must open with "Harbor update:", and the developer is tired of using regular expressions to cut Claude Opus 4.5's introductory sentence.

A prefill in the Claude Messages API sets how the response begins, whether to start in a fixed format or to skip a preamble. It is text in an `assistant` message placed last in `messages`. It works only on Claude 4.5 and earlier models that aren't retired on the platform in use, and other models return a 400 error. Claude Opus 4.5 is deprecated on Anthropic-operated platforms.

Claude continues from the prefill and returns only the continuation, so the Python code joins the two parts:

```python
prefill = "Harbor update:"
message = anthropic.Anthropic().messages.create(
    model="claude-opus-4-5-20251101",
    max_tokens=1024,
    messages=[
        {"role": "user", "content": "Write the bulletin: light wind, dock 2 closed."},
        {"role": "assistant", "content": prefill},
    ],
)
text = next(b.text for b in message.content if b.type == "text")
print(prefill + text)
```